Going live on many platforms with fewer manual clicks is the stated aim of one plugin in the Claude marketplace. Its listing uses the words "an AI-powered streaming agent that gets you live everywhere with less clicking" and proposes that the service become a native part of the user's AI workflow. The plugin described this way is Restream, which covers 30+ streaming destinations.